**I've been assuming that I should append a state-lock block to each segment prompt so props stay consistent between cuts. Is that what the QuickDesign skill recommends?**

It recommends the opposite. The QuickDesign skill's narrative-arc reference says not to add a state-lock block, that is, extra prompt text fixing the state of props, to multi-segment video prompts. Its reasoning is that each segment's action line already constrains props by what it includes or excludes: if the action says "she bites the crystal", the crystal is present. One caveat from the same reference applies. When the desired state conflicts with the reference image, the reference image wins, so a significant state change calls for a state-matched reference image for that segment.